Amina, who builds internal tools at a logistics firm, has code that gets notified whenever her agent is about to act. She assumed it could only watch. Now she needs more: some requests should be refused, some should be corrected, and occasionally Claude should be told something extra about the project.

The callback function of a Claude Agent SDK hook can do all of this. A hook is code that the SDK runs when an agent event occurs, for example `PreToolUse` before a tool call. The callback receives the event's details and returns an output object, which the SDK applies. Through that object Amina has four options: allow the operation, block it, modify the input, or inject context into the conversation. To block a tool call, for instance, a `PreToolUse` callback returns `permissionDecision: "deny"` inside `hookSpecificOutput`. An empty object makes no decision, and normal permissions apply.